**Who picks the architecture in `/feature-dev`, me or Claude?**

You do, after hearing Claude's view. In Phase 4 of the Feature Development Plugin's `/feature-dev` command, code-architect agents each propose an implementation approach, and Claude is told to review them all and form an opinion on which fits this specific task. It should weigh whether the work is a small fix or a large feature, along with urgency, complexity and team context. What you get is a brief summary of each approach, a comparison of trade-offs, Claude's recommendation with reasoning, and the concrete implementation differences. Claude is then to ask which approach you prefer.